Where money is flowing in an industry, along with VC (venture capital) trends and M&A (mergers and acquisitions) activity, is what Anthropic's research-agent demo gathers under the heading Investment and Funding. For the forward view, analyst forecasts, the opinions of industry leaders and conference themes feed the heading Expert Predictions. The `/market-trends` slash command in the claude-agent-sdk-demos repository defines both headings as parts of its framework.